To find drug discovery opportunities and run investigations more quickly over a wider span of data, scientists at Bristol Myers Squibb linked lab notebooks with past studies using Claude, according to Anthropic's case study "Speeding up new medicine discovery." For early-stage discovery, the company's teams were also examining whether a then newly announced Anthropic offering could speed up their work. That offering was Claude Science.